During a quarterly cleanup, the maintainer of a gardening-advice chatbot notices that it still calls Claude Sonnet 4.6 and wonders whether the model is about to stop answering. It is not. Claude Sonnet 4.6, model ID `claude-sonnet-4-6`, was released on February 17, 2026 and is now a legacy model, but it remains available on Claude Platform, so the chatbot keeps working.

The legacy label reflects that a newer model holds the Sonnet slot: Claude Sonnet 5.6 is the current Sonnet model. Anthropic suggests that developers on Claude Sonnet 4.6 consider migrating to Claude Sonnet 5.6, and it publishes a migration guide covering what changes in that move. The maintainer can leave production on `claude-sonnet-4-6` for now, read the Claude Sonnet 5.6 migration guide, and schedule the switch as ordinary work.